Felix maintains software for a pharmacy chain and lives in his code editor. He reasons that because Claude runs there on his own laptop, it must count as local and be fine for a bug involving real prescription records.

That reasoning fails. His Claude Enterprise organization has the HIPAA configuration applied, which brings Claude Code (local mode) under the Business Associate Agreement (BAA) with Anthropic. The Claude Code extensions for VS Code and JetBrains are available, and their sessions do get the HIPAA configuration. They are still not covered, because Claude Code (local mode) includes only the terminal and the Code tab of Claude Desktop.

Felix can keep using the extension for work without protected health information. For this bug he should switch to the Code tab, once an Owner has enabled it, or to the terminal, signed in with his Claude Enterprise account and connected directly to Anthropic.